**The `resources` parameter**

`resources` is a parameter of `client.beta.sessions.create` in the Anthropic Python SDK for Claude Managed Agents. It puts data into a session's container before the agent starts. One use is mounting individual files uploaded through the Files API, each with a `file_id` and a `mount_path`. The same field can also clone a GitHub repo in place of mounting files one by one. The file form looks like this, with two previously uploaded file objects:

```python
resources=[
    {"type": "file", "file_id": calc_file.id, "mount_path": "calc.py"},
    {"type": "file", "file_id": test_file.id, "mount_path": "test_calc.py"},
]
```